**Q: One of our internal MCP tools runs for a long time. Anything to design for before exposing it to claude.ai via a Claude Enterprise tunnel?**

Make the tool safe to repeat. Calls that travel through an MCP tunnel, the connection between claude.ai and a private Model Context Protocol (MCP) server, can be interrupted, and the recommended practice for long-running tools is to allow for that.

Suppose your tool builds a large report and saves it as a record. If a call is cut off partway and the tool gets called again with the same input, the second run shouldn't leave a duplicate record or build on half-finished work. Review each long-running tool on the server with that repeat call in mind.